**Upgrade checklist for platform teams: Claude Code 2.1.311 and 2.1.312**

Work through the items that match the infrastructure you run.

- [ ] **Claude apps gateway: pick the identity claim.** An id_token carries claims about the signed-in person. Version 2.1.312 (October 27, 2026) added `oidc.user_id_claim`, which tells the gateway to identify people by a claim other than `sub`. Microsoft Entra ID's `oid` is one such claim. Decide which claim your organization wants to use.

- [ ] **Self-hosted runner: review idle handling.** If sessions leave processes running on the host, look at `--hold-idle-file` and `--max-hold-min`. Both were added to `self-hosted-runner` in 2.1.311 (October 26, 2026) to keep an idle session for as long as the host reports such processes.

- [ ] **Automation: find tools that read raw output.** In 2.1.311, `--output-format json` and `stream-json` began escaping three kinds of character inside strings as `\uXXXX`: DEL, C1 control characters and Unicode format characters. A consumer that parses the JSON sees the same values as before. A consumer that compares raw text, such as a saved snapshot, may see a difference.

- [ ] **Claude Tag in Slack: audit attached skills.** Open the Skills view that 2.1.311 added to Claude Tag analytics. It reports how frequently Claude runs each attached skill in Slack channels and points out the unused ones. Admin settings gained Usage links in the same change.

- [ ] **Confirm the installed version** on each machine with `claude --version`.